"Token" names the smallest individual unit that a language model works with. There is no single size for it: one token may correspond to a word, another to a subword (a piece of a word), another to a character, and with Unicode a token may even be a byte. Claude receives text to evaluate as a series of characters, which is encoded into a series of tokens for the model to process.